**Q: I'm porting my Skill upload script to Microsoft Foundry. I assume I only swap the hostname and keep `Authorization: Bearer`, right?**

More changes than the hostname. On Microsoft Foundry, the request to create a Skill authenticates with an `api-key` header instead of `Authorization: Bearer`, and the path gains an `/anthropic` prefix, becoming `/anthropic/v1/skills`. The host is built from your Foundry resource:

```bash
curl https://$ANTHROPIC_FOUNDRY_RESOURCE.services.ai.azure.com/anthropic/v1/skills \
    -H 'Content-Type: multipart/form-data' \
    -H 'anthropic-version: 2026-10-21' \
    -H "api-key: $ANTHROPIC_FOUNDRY_API_KEY" \
    -F 'files[]=@/path/to/file'
```

The key from `$ANTHROPIC_FOUNDRY_API_KEY` goes into `api-key` with no `Bearer` word in front. The rest of your script carries over: it remains a multipart POST with `anthropic-version: 2026-10-21` and files in `files[]`.